An operations engineer runs Claude Code unattended every night to summarize server logs. One morning the report is missing: the run ended with exit code 1 and `Configuration error in /home/user/.claude.json`, followed by a JSON parser's message. She wants the next such failure to recover with nobody awake.

The message means Claude Code couldn't parse `~/.claude.json`, the file holding account details, MCP servers and per-project state. By default, a non-interactive start such as `claude -p` exits with code 1 in that case. On Claude Code v2.1.348 or later, she can set `CLAUDE_CODE_RESTORE_CONFIG_FROM_BACKUP`, which lets `claude -p` restore a backup and keep running. On an earlier version she repairs the file herself, for example by running the `cp` line that the output prints when a backup is found.